Jake Heller, Head of Product for CoCounsel at Thomson Reuters, commented on Anthropic's Citations feature in its June 23, 2025 announcement. On citing sources, he said: "We first built this ourselves, but it was really hard to build and maintain." He added that Citations "makes citing and linking to primary sources much easier to build, maintain, and deploy to our users," and that the capability helps minimize hallucination risk and strengthens trust in AI-generated content. CoCounsel is Thomson Reuters' Claude-powered AI platform.